**I changed a few packages in my Zoom Video SDK React Native project and now it won't build properly. Do I really need to reinstall pods and Gradle dependencies too?**

You do. Reinstalling pods and Gradle dependencies after package changes is one of the three steps that the Zoom plugin's React Native Video SDK troubleshooting guide gives for platform build and runtime issues. Pods are the native dependencies on the iOS side, and Gradle handles them on Android.

The guide, part of the Zoom plugin for Claude in anthropics/knowledge-work-plugins, also says to verify that your React Native version and the package version are compatible with each other. Its remaining step is to validate the native bridge files and the linked binaries.